Less than 18 months of hold period remaining wins a tie between AI opportunities, on the reasoning that such opportunities have to move now or not at all. Before the tiebreaker applies, every leverage point across all portfolio companies sits in one list ordered by dollar impact (annualized EBITDA contribution: cost out plus revenue lift, net of tool cost), speed to value (months to first measurable result) and probability (discounted for data quality, change management risk and management team capability). This ranking method is set out in Anthropic's `ai-readiness` skill in the anthropics/financial-services repository.